**Two of us are arguing: is there one Claude Code command for Managed Agents, or separate ones for building and auditing?**

They are separate. The `claude-api` skill, an open-source Agent Skill that ships with Claude Code, has one subcommand for each job on Claude Managed Agents (beta), Anthropic's hosted surface for stateful agents:

```text
/claude-api managed-agents-onboard
/claude-api managed-agents-secure
```

The first scaffolds a new agent. The second takes an agent that already exists and compares its settings with the guide "Secure your Managed Agents deployment". That check is read-only and changes nothing. It belongs to the version of the skill bundled with Claude Code, so run it there. Choose `managed-agents-onboard` when you have no agent yet, and `managed-agents-secure` when you have one to review.